# Decision guide: Create with Claude or Create a plugin?

Plugins in claude.ai and the Claude desktop app package skills, commands, and connectors. The **Add** menu on the your plugins page offers two ways to make one for yourself. The choice depends on whether you want to write the contents.

| | **Create with Claude** | **Create a plugin** |
|---|---|---|
| What opens | A new conversation, or a new Cowork task in the desktop app | A form, then an editor |
| What you supply | A description of what you need | The plugin's name, what it helps with, and the written skills, commands, and connectors |
| How it starts | A plugin-creation request is prefilled for you to send | You fill in the form |

**Pick Create with Claude** when you can describe the task the plugin should handle but don't want to write skill files. A manager who can explain how a weekly status summary should read, and who has never written a skill, fits this case. The manager describes the need, Claude produces the plugin, and the manager saves it without authoring any files.

**Pick Create a plugin** when you already know what each piece should say. Someone with the exact wording of every skill and command in mind can type it into the editor.

**When neither option is there,** there is no choice to make, because plugin creation isn't available on the account. Two parties can switch it off: the organization, and the IT department through its configuration of the Claude desktop app.